**I'm new to this API. How do I tell whether a skill was used in Claude Code or in chat? My rows don't have a `product` field.**

The `product` field appears only when you ask for it. Add `group_by[]=product` to your call to the Claude Enterprise Get Skill Usage endpoint (`GET /v1/organizations/analytics/skills`), and each row then states which product produced its activity. The possible values are `chat`, `claude_code`, `cowork`, `office_agent` and `chat_cowork_unified` (Chat and Cowork unified, which is Cowork's features inside claude.ai chat). These are the canonical Cost & Usage product names. Office Agent comes back as the single value `office_agent`; to split it by surface, read that row's `office_metrics`, which has `excel`, `outlook`, `powerpoint` and `word` entries.